Permissions on a scheduled deployment, the feature that runs an agent at set times on self-hosted Claude Managed Agents, are divided between its creator and administrators. Three actions belong to the creator alone: updating the deployment, unpausing it, and running it manually. An administrator has three powers over anyone's deployment: reading it, pausing it, and archiving it. An administrator who pauses a teammate's deployment therefore can't be the one to unpause it.